Say a fact appears in three places in the artifact behind a Claude-powered app, and eval transcripts show that the model reached none of them. A fourth copy is the wrong fix. Better options are to gather the duplicates in a single table, divide a monolithic file, or correct the routing that should lead to the content. In `/claude-api hillclimb` these cases are structural failures, and the remedy assigned to them is to reorganize.